After a full day of migrating database schemas in one Claude Code conversation, Amara hits a wall. Auto mode denies an action with `gave no verdict (the conversation is too long for the check)`. She types "try again" three times and gets an identical denial each time.

Resending can't work here. The server-side classifier that reviews actions for auto mode can't handle a conversation this long, and every new message meets the same denial until the conversation shrinks. The fix is to compact it from the Claude Code prompt:

```text
/compact
```

Once the conversation is shorter, she can send another message to have Claude try again.

Amara also remembers disabling auto-compact weeks ago. Turning it back on lets Claude Code do the compaction by itself the next time the conversation grows too long.